`cache_read_input_tokens`, set against uncached input in a Usage and Cost Analytics API report, gives the real prompt cache hit rate of a Claude Platform organization. The same measured profile answers three more questions directly: how much traffic already rides the batch tier, how input compares with output, and which models, keys and workspaces hold most of the spend. Claude Enterprise organizations cannot get the key, workspace or batch-tier views.